**Routing organization settings and policy requests through a proxy**

Some networks require a proxy for the requests that Claude Code makes for organization settings and policy. On such a network, the variable to set from version 2.1.323 onward is `HTTPS_PROXY`. The reason is a change in that release: these requests ignore a proxy whose only definition comes from `ALL_PROXY`.